**Q: If I delete my Claude account and change my mind later, can I get it back? What happens to my old conversations?**

Deleting a consumer Claude account (Claude Free, Pro or Max) is permanent, so don't treat it as a pause that you can reverse. Once the account is deleted, you will no longer have access to your saved chats. The same holds when an account on one of those plans has been used with Claude Code. If some of those conversations matter to you, Anthropic recommends exporting your data first, and only then clicking "Delete Account" under Settings > Account.